Batch API requests are outside what an organization's reviewers can examine when a workspace uses Enterprise Frontier Safeguards. For the review work that does exist in such a workspace, responsibility sits with the organization: its own team, rather than Anthropic's, receives the item to review. That item is called a Safety Case.